An engineering manager browsing anthropics/oncall-kit on GitHub opens a file that describes an autoscaler failure on 2026-05-08 and wonders whether she is reading about a real outage. She is not. The file, `test-fixtures/corpus/threads/INC-2021.md`, is one of the made-up incident threads that the On-Call Kit includes as test fixtures, and its heading says so:

```
# INC-2021 — 2026-05-08 (FICTIONAL — test fixture)
```

It looks real because it follows the shape of an incident-channel conversation. An alerts-bot reports `runner-capacity` firing at 02:10. A responder, Priya Shah, first guesses cloud quota and rules it out because the quota dashboard is green. She checks `runner.available` by pool, autoscaler logs, NotReady nodes, and node image and driver versions. The root cause is a stuck autoscaler, with agents not joining after cloud API errors. She restarts the autoscaler and resolves at +39m.